**Q: First time doing this. I clicked the red "Delete organization" button in Claude Console and a pop-up appeared with my org's name on it. Is the organization gone already? What do I click?**

Nothing has been deleted yet. The pop-up is the "Delete [your org name]" modal, which appears after a Claude Console Admin clicks "Delete organization" on the Organization page. To move forward, click "Acknowledge & continue." The step after that asks you to type a confirmation phrase and click "Delete this organization." Use this pause to read the name in the modal and check that it's the organization you intend to remove. Deletion affects every member and can't be reversed after seven days, so continue only once users are notified and your data is backed up.